The Amazon Bedrock setup for zero data retention (ZDR) for end customers, your company's own customers, is done for each AWS account that serves them and opens with these steps, in this order:

1. Request access in AWS.
2. Link the account and accept the terms in Anthropic's Verification Portal.
3. Check and mark eligible end customers, then move everyone else's traffic out of the account.
4. Opt in.
5. Check the models and set the retention mode.

After those, ask your Anthropic account team to confirm that ZDR is on before telling end customers it applies.